Version pins are accepted in `packages`, the preinstall field of a Claude Managed Agents (beta) cloud environment, and the separator varies by manager. This Python value has one entry for each:

```python
"packages": {
    "apt": ["graphviz"],
    "cargo": ["hyperfine@1.18.0"],
    "gem": ["rails:7.1.0"],
    "go": ["golang.org/x/tools/cmd/goimports@latest"],
    "npm": ["express@4.18.0"],
    "pip": ["sqlalchemy==2.0.30"],
}
```

The `cargo`, `gem`, `npm` and `pip` entries name specific versions. The `go` entry uses `@latest`, and the `apt` entry is a bare name. Under `limited` networking, `allow_package_managers` must also be `true`.